A museum's chat guide answers visitors' questions from a long exhibition handbook. Henrik, who maintains it, logs how many tokens get reused per turn. The number creeps upward, and he wants a rule for what it should be.

With incremental prompt caching in the Claude API, `"cache_control": {"type": "ephemeral"}` marks the system prompt and moves to the newest user message on each turn. Each turn's cache read then equals the previous turn's cache read plus its cache write.

In the Claude Cookbook example (August 14, 2024, `claude-sonnet-4-5`), turn 2 read 187,360 tokens and wrote 36, so turn 3 read 187,396. Turn 3 wrote 258, so turn 4 read 187,654.

Henrik can compare two consecutive `client.messages.create` results from the Python SDK:

```python
expected = previous.usage.cache_read_input_tokens + previous.usage.cache_creation_input_tokens
print(expected, current.usage.cache_read_input_tokens)
```